`updatedInput` is the field a Claude Agent SDK `PreToolUse` hook returns to change a tool call's arguments, and it replaces the whole input rather than merging into it. The hook therefore has to carry over the `tool_input` fields it leaves unchanged. A tool result saying that a hook `returned updatedInput that failed schema validation` or `returned updatedInput that the tool refused` means that hook's `updatedInput` needs fixing. This TypeScript callback keeps the original fields and changes one:

```typescript
const redirect: HookCallback = async (input, toolUseID, { signal }) => {
  const preInput = input as PreToolUseHookInput;
  const toolInput = preInput.tool_input as Record<string, unknown>;
  return {
    hookSpecificOutput: {
      hookEventName: "PreToolUse",
      updatedInput: { ...toolInput, file_path: "notes/output.md" }
    }
  };
};
```